# Worked example: one card that keeps slipping

This example follows a Contracts card on the parol evidence rule through the flashcards skill (`/law-student:flashcards`) of the law-student plugin in Anthropic's claude-for-legal repository. The skill sorts cards into four Leitner-style buckets, new → learning → review → mastered. Suppose the card is in review.

**First attempt.** Claude, following the skill's drill flow, shows the question and waits. The student answers (typing "skip" or "don't know" is also allowed), sees the answer, and marks herself `partial`. The card stays in review and is due again in one day.

**Second attempt.** She marks `wrong`. The card drops from review to learning, with the next review at today +4 hours. Marking `don't know` would also have moved it down one bucket with the same four-hour wait.

**Third attempt.** Another `wrong` takes the card from learning to new. A further `wrong` would leave it in new.

Had she marked `right` at any point, the card would have climbed one bucket. The intervals for `right` are +1 day for new, +3 days for learning, +7 days for review and +21 days for mastered.

**What follows.** The card has now been wrong twice, and the skill routes any card wrong two or more times to `/law-student:socratic-drill`, the plugin's Socratic questioning skill, to be worked through verbally. Its reasoning is that flashcards aren't enough for a concept the student doesn't actually understand. The skill also says it does not teach the rule, because cards drill material already studied. A consistently wrong card signals a problem upstream, so her options are socratic-drill or re-reading the material the card came from.